“You have view-only access here” goes with a page in Claude Platform's Verification Portal that offers you no **Link account** button. There are two ways forward: ask an admin of all the organizations that are linked to yours in the portal to link the cloud account, or contact Anthropic support. Switching into a different organization just to obtain the button is a mistake, since you can't move the link once it's made.